A budget owner at a consultancy wants to say yes to a request for a higher spending cap by pressing a button in the team's chat bot. The bot is written in Go, and its maintainer has the request's ID at hand when the button is pressed.

The Anthropic Go SDK approves a spend limit increase request with the beta method `client.Beta.Organization.SpendLimits.IncreaseRequests.Approve`. It takes a context, the request ID as a string, and a body of type `anthropic.BetaOrganizationSpendLimitIncreaseRequestApproveParams`. The call is POST /v1/organizations/spend_limit_increase_requests/{spend_limit_increase_request_id}/approve.

```go
// client: the SDK client; ctx: a context.Context
// body: anthropic.BetaOrganizationSpendLimitIncreaseRequestApproveParams
res, err := client.Beta.Organization.SpendLimits.IncreaseRequests.Approve(ctx, spendLimitIncreaseRequestID, body)
if err != nil {
	return err
}
```

`Approve` has its own response type. It returns `(*anthropic.BetaOrganizationSpendLimitIncreaseRequestApproveResponse, error)`, whereas the sibling `Deny` method returns a `*anthropic.BetaSpendLimitIncreaseRequest`.